The token endpoint at `auth.claude.com` renews a customer's credentials in Linked billing, part of the Claude Platform OAuth beta. Your back end sends it the customer's refresh token and gets a fresh pair back: a new access token and a new refresh token. The call has to happen before the current access token expires, and an access token is valid for no more than 1 hour. Afterward, the returned refresh token supersedes the one you submitted, while the earlier access token keeps working for a few minutes at most.